A logistics company's tool reads shipping manifests that carriers publish online. The prototype passed Claude a web link to each manifest through the Claude API, and now the developer is moving the tool to Amazon Bedrock and wonders whether links will carry over.

They will not. PDF support is stable on Amazon Bedrock, including `bedrock-runtime`, but only base64 sources are accepted there, meaning the file's bytes encoded as text inside the request. Claude Models on Google Cloud (Google managed) has the same base64-only rule. The Claude API, Claude Platform on AWS, and Claude Models on Google Cloud (Anthropic managed) are stable with no noted restriction on source type.

For Bedrock, the tool downloads each manifest, encodes it into `pdf_data`, and builds the document block as in this Python fragment:

```python
{
    "type": "document",
    "source": {
        "type": "base64",
        "media_type": "application/pdf",
        "data": pdf_data,
    },
}
```